A brewery's inventory bot looks up stock by passing a label to a lookup tool, and the handler checks that label against a dictionary of known names. On Claude Haiku 3.5 the lookups worked. After the move to Claude Haiku 5.5, an occasional label that looks correct in the logs comes back as not found.

Claude 4.5 and later models, Claude Haiku 5.5 included, keep trailing newlines in the string parameters of tool calls. A value can end with `\n`, which breaks an exact comparison written for Claude Haiku 3.5 or Claude Haiku 3. The handler has to allow for it, for example in Python:

```python
def find_stock(label, stock):
    return stock.get(label.rstrip("\n"))
```

Here `label` is the string the model supplied. Any other place that matches tool call strings exactly deserves the same check.